**One list for the driver, two routes to Claude**

A driver doesn't need separate channels for different events. Refused navigations and dismissed native dialogs sit in the same list as opened tabs and download events, covering the time since the last state report. The beta browser toolset (Python and TypeScript SDKs) then treats the first two differently: they aren't API state changes, so Claude gets them as text outside the `browser_state` block. The list is named `state_changes`.